I've run a lab for years, and I assumed Anthropic's "Claude Science AMA" webinar was just background on why they made the product, with nothing practical for getting going. Am I wrong about that?

That assumption misses two of the three listed topics. Anthropic's on-demand webinar "Claude Science AMA: How to accelerate scientific discovery" does explain why Anthropic built Claude Science, its AI workbench for scientific research, and what problems the product solves for scientists. It also includes live demos of how Claude accelerates scientific discovery, and it covers what it takes to get started, with tutorials and best practices. Alongside the demos, the Claude Science product team holds an open Q&A.